**What happens to leftovers? Some Compliance API Security posture fields have no OCSF home, and others arrive empty.**

These are two separate rules in the mapping to the Open Cybersecurity Schema Framework (OCSF) 1.6.0. A field with no OCSF attribute goes into the `unmapped` object, keeping the name it has in the Activity Feed. That includes fields your handler has never seen. The actor type is a standing example: `actor.type` is copied unchanged to `unmapped.actor.type`.

```json
{ "unmapped": { "actor": { "type": "user_actor" } } }
```

For a field that is absent or `null` in the activity, leave the matching OCSF attribute out of the event entirely.